**Why are there cookies starting with "intercom-" on claude.ai, and when do they expire?**

Those are third-party cookies from Intercom, used on .anthropic.com and .claude.ai. Anthropic lists three of them. `intercom-device-id-#######` serves functionality and security and has a lifespan of 9 months. `intercom-id-#######` and `intercom-session-#######` both have support preferences as their purpose, and each expires after 1 week. All three Intercom cookies sit in Anthropic's Necessary cookies category, the group that provides basic functionality of its Services and that cannot be refused.